Before blocking data storage on an Amazon Bedrock account, you need to know whether each Claude model you serve can run with zero data retention (ZDR). A model qualifies when it allows the retention mode `none`, under which Bedrock blocks models that would store requests or responses. The `bedrock-mantle` endpoint offers a request for this, "Check a model's effective mode and allowed modes" in AWS's data retention guide. The answer is in the `allowed_modes` field of its result.